**A setup guide asks for a variable that Claude Desktop's configuration doesn't hold**

Priya manages laptops for an architecture firm that runs Claude Desktop on third-party (3P). The setup guide she is following tells her to put an environment variable in Claude Code's administrator settings. She opens the firm's Claude Desktop configuration to add it and wonders whether that is the right place.

It isn't. The variable belongs in Claude Code managed settings, an administrator policy for Claude Code that is separate from the Claude Desktop configuration. When a guide for Claude Desktop on 3P calls for a key or an environment variable in those settings, Priya deploys it to the machine that the guide names. That target can be the device itself, an SSH host, or a Windows Subsystem for Linux (WSL) distribution, so she reads the guide for the target before deploying anything.